**Q: When I ask Claude to build an app, should I just list the features? I assumed style notes were wasted words since it'll pick its own design anyway.**

Style notes are worth including. For more sophisticated designs, giving Claude direction about the aesthetic you want produces dramatically better results. Put the look and feel in your prompt alongside the feature list. Claude Academy's bucket list example does this by asking for something that feels like browsing a high-end boutique and looks like "a world-class iOS app," with clean, intentional graphic design and typography, spacing and hierarchy that feel curated. Describe your own target in similarly concrete terms when Claude is building an interactive app for you in conversation.